Before upgrading, the maintainer of a fantasy-football recap writer lists everything that might break on Claude API version `2026-10-21`. Her code picks among several Claude models and sends three settings that tune how varied the recaps sound: `temperature`, `top_p` and `top_k`. She plans to keep them for the older models and drop them only for the newest.

That plan fails. On API version `2026-10-21`, a request that contains any one of those three parameters is rejected with a 400 validation error (`invalid_request_error`), and the rule covers every model. Choosing an older model does not avoid it, and neither does sending only one of the three.

The upgrade therefore needs all three fields deleted from every request body. A 400 is not retryable, so resending the same request will not help; the parameter has to be removed.